**New to this, so bear with me. I figured the AfterShip Channels for TikTok Shop plugin for Claude had a single creator search tool and nothing more on that front. True?**

No, search is one of five creator tools that the plugin lists in the Claude marketplace. The full set is `search-creators`, `resolve-creators`, `get-creator`, `get-creator-lists` and `get-creator-list`. AfterShip Channels for TikTok Shop also has two related pairs, each with a plural and a singular name. Samples are covered by `get-samples` and `get-sample`, while outreach is covered by `get-outreaches` and `get-outreach`. Take care with `get-creator-lists` and `get-creator-list`, which are separate tools whose names differ only in the final letter.